Prompts, responses and model reasoning, once encrypted in Anthropic's format, are known as Sealed Safety Data. An eligible organization that wants this data held in its own cloud account, and not on Anthropic-managed storage, uses Enterprise Frontier Safeguards (EFS), a beta Zero Data Retention offering, and provides a bucket for the data to be written to. Owning the bucket doesn't make the contents readable to the organization's team. The EFS component to set up for this purpose is customer-owned storage.